**Troubleshooting: refused requests on an EFS customer-held S3 bucket**

These entries cover a bucket created from Anthropic's CloudFormation template for Enterprise Frontier Safeguards (EFS) on Claude Platform. Do not fix a refusal by editing the bucket policy, the roles or their policies after deployment.

**One of your own IAM roles is refused all S3 actions.** Check its name. Two bucket policy statements, `OnlyThisStacksAnthropicRoles` and `NoAnthropicRoleUnderAPath`, deny `s3:*` to roles named `anthropic-efs-*`. A role escapes them only if it lives in the bucket's AWS account, has no path, and fits `anthropic-efs-${RoleDigest}-*`, where `RoleDigest` is the stack's 20-character parameter. Keep `anthropic-efs-` out of the name and path of any role of yours that needs the bucket, including the one that deploys the template.

**A client is refused whichever role it uses.** Check the transport. The `RequireTls` statement blocks all S3 actions, on the bucket and on objects alike, whenever `aws:SecureTransport` is `"false"`. Connect with TLS.

**Anthropic cannot use the roles.** Check the `OrganizationId` and `UserProfileId` parameters, since the required `sts:ExternalId` is built from them. A stack with a user profile ID expects `anthropic-efs:${OrganizationId}:${UserProfileId}`. A stack without one expects `anthropic-efs:${OrganizationId}`.

**You cannot assume the ingest, read, maintenance, media-erasure or verify role yourself.** That is intended. Their trust policies admit only principals of AWS account 804820989669 that match `role/anthropic-storage-broker-*` and satisfy `aws:PrincipalOrgID` for Anthropic's organization. Those callers must also present the correct external ID and a permitted `sts:SourceIdentity`.

Some refused attempts during "Test setup" are expected: the check tries the roles, and certain tries are meant to fail.